**`allowed_domains` and `blocked_domains`: permitted characters and rejected extras**

`allowed_domains` and `blocked_domains` hold plain hostnames for the `web_search` and `web_fetch` tools of Claude Managed Agents (beta header `managed-agents-2026-04-01`). Each item is a registrable domain name or a subdomain of one, built from ASCII letters, digits, hyphens, underscores and dots. The API rejects an item that has any of the following:

- a scheme, as in `https://example.com`
- a port, as in `example.com:443`
- credentials
- whitespace
- a label that starts or ends with a hyphen